**Q: Do I need to install anything for Claude Cowork to sort folders on my computer? I run Ubuntu.**

Yes, install the Claude Desktop app. Claude Cowork requires it for any work on local files, desktop applications, or the browser. The app is available for macOS, Windows, and Linux. Linux support is in beta and covers Debian and Ubuntu, so your machine is on a supported distribution. Cowork can also be used on the web and in the Claude mobile app, subject to your organization's settings, but those don't replace the desktop app for organizing files stored on your computer. You also need a paid Claude plan.